**The agent says its hostname is `cma-sandbox-` something. Is that right?**

*That isn't my laptop's name. I'm running the self-hosted Claude Managed Agents Docker Compose stack and sent the agent this:*

```text
Run `hostname` with the bash tool and tell me the output.
```

That reply is the one you want. A hostname starting with `cma-sandbox-` is the name of the sandbox container that ran the command, which confirms that the bash tool ran in a sandbox and not on your machine. You can cross-check from the Docker side while the chat is still open:

```bash
docker ps --filter label=cma-server.sandbox
```

The list shows the container that the agent reported. Check promptly, since the container exits about a minute after a turn ends.